**The two values of `is_coordinated`**

`is_coordinated` is a boolean in the Claude Compliance API's project data for Claude Enterprise organizations. A value of `false` marks a classic claude.ai project, which bundles chats. A value of `true` marks a project in the new projects experience, one ongoing conversation in which Claude coordinates related work. The flag matters because the project endpoints return both kinds in one list with the same fields, so the shape of an entry doesn't reveal which kind it is.